**Q: I'm new to this. Some of our customers already have accounts with us. If they pick Continue with Claude while adding our connector, can I get their email to match them up? And their name?**

Both are available, each through its own scope, which is a set of details that your OAuth app asks for. With signing in with Claude, a beta feature, the ID token from `auth.claude.com` includes the person's email address when your app requests the `email` scope. To match an existing account, use that address together with the `email_verified` claim.

The name comes with the `profile` scope, with one exception: it is sent only if the person's Claude account has a name. Requesting `profile` therefore doesn't guarantee a name in every ID token, and your sign-up code has to allow for a missing one.